Matching each batch answer to the request that produced it relies on `custom_id`, the label given to a request when a batch is created in Claude's Message Batches API. That label returns on each result, next to the outcome in `result.result.type`. In TypeScript, the results come from `client.messages.batches.results`, awaited with the created batch's ID and consumed in a `for await` loop.

```typescript
const outcomes = new Map();
const results = await client.messages.batches.results(messageBatch.id);
for await (const result of results) {
  outcomes.set(result.custom_id, result.result.type);
}
```